# Case study: a cleanup script that misread a `404` on a Claude Tag credential

A team managed a Claude Tag Bundle, which holds repositories, plugins, credentials and domain entries, with a Python script that called the Claude Tag API (beta, Claude Enterprise organizations only). The script sent a `DELETE` for an old credential, got a `503`, backed off, resent the request and got a `404`. It logged the credential as removed. A week later the credential was still in the Bundle.

**Cause.** For most resources the inference was sound: when a resent `DELETE` returns `404`, the resource is already gone. Credentials need one more check. Around the time of the run, a teammate had replaced the secret in claude.ai, which gives a credential a different ID. The ID that the script held no longer matched anything.

**Fix.** After a `404` on a credential's ID, the script now lists the Bundle's credentials and searches for an entry with the same name and hosts.

The review also changed how adds are handled. A `503` never reveals whether a change was stored, so the script reads the error code on the resend:

```python
def add_was_stored(body: dict) -> bool:
    details = body.get("error", {}).get("details") or {}
    return details.get("error_code") in (
        "credential_already_exists",
        "domain_already_exists",
    )
```

The lookup tolerates a missing field on purpose. Errors use the standard Claude API error shape, and `error.details.error_code` can appear where one status has several causes. Without a code, the script goes by the status. A `503` on a channel setup request, for instance, has no code, and the channel might already be set up.

Teams that call the API through the SDK or the `ant` CLI should install the latest version before investigating a failure like this one.